A platform lead oversees a few dozen small tools, such as email lookups and weather checks, deployed as many copies behind a load balancer. None keeps anything between calls. He wants to know whether the protocol's approach to mid-call questions was designed for a fleet like his or for heavyweight, long-running jobs.

His fleet is the target. Model Context Protocol (MCP) proposal SEP-2322, "Multi Round-Trip Requests" (created 2026-02-03, status Final), divides tools into ephemeral ones, which accumulate no server-side state, and persistent ones, which do. It states that the vast majority of MCP tools will be ephemeral and that deployment in a horizontally scaled, load-balanced service is extremely common, so it optimizes for that case. The mechanism needs neither shared storage nor stateful load balancing. Implementation requirements come from the current MCP specification and its changelog.